While testing a budget review tool for a retail chain on Claude Enterprise, a developer asked for 20 rows of employee spending caps and watched hundreds print. She suspected a bug in this Python SDK code:

```python
client = anthropic.Anthropic()

effective_limits = client.beta.organization.spend_limits.effective.list(limit=20)

for effective_limit in effective_limits:
    print(effective_limit.period_to_date_spend)
```

The output is expected behavior for the Spend Limits API. The SDK fetches more pages automatically as the loop goes through the results, and the `ant` CLI does the same. The `limit` parameter therefore sets the page size and does not cap the total, so `limit=20` means 20 rows per page.

To review the whole company, she can leave the loop alone and skip writing her own paging logic. To see only a sample, she can count rows and break out of the loop.